**Q: I have dozens of apps storing data in AppData. Do I need to add an srt exclusion for every one that srt doesn't already know about?**

You don't. The Windows exclusion list in Anthropic Sandbox Runtime (srt) covers known stores, but an unlisted application is not exposed for that reason. `AppData` holds the data of every application you run, and an application's directory there is not readable to sandboxed commands unless the list of readable directories names it or you add it yourself. An exclusion is therefore needed only for a store that lies inside a readable directory.